Servers at a restaurant group receive wages, expense reimbursements, gifts and retirement contributions. The HR business partner needs to know which of these count when overtime pay is calculated.

According to the wage-hour-qa skill in Anthropic's claude-for-legal employment-legal plugin, overtime rests on the FLSA "regular rate," and that rate is not just the hourly wage. Under 29 U.S.C. §207(e) it is all remuneration for employment except the eight statutory exclusions in §207(e)(1)–(8). The skill's examples of exclusions are discretionary bonuses, gifts, premium pay, expense reimbursements, profit-sharing plans meeting the DOL regulations, stock options meeting §207(e)(8), and retirement/insurance contributions.

Inclusion is therefore the starting point. Each pay item gets checked against the eight exclusions, and anything not within them is in the regular rate. Like every output of the plugin, the answer is a draft for attorney review.